Storage is tight on a home renovation budgeting app, so a cleanup routine shortens long strings in saved conversations. One field it targets is an unreadable string attached to Claude's reasoning, which the developer took for debug noise.

That string is the signature of a thinking block. In the Anthropic PHP SDK, each `ThinkingBlock` in a response has a `signature` property next to its `thinking` text. The value is opaque, meaning the application has nothing to read or interpret in it. When thinking blocks are passed back to Claude in a multi-turn conversation, the signature must be preserved verbatim.

```php
use Anthropic\Messages\ThinkingBlock;

foreach ($message->content as $block) {
    if ($block instanceof ThinkingBlock) {
        $savedSignature = $block->signature; // store exactly as received
    }
}
```

Since the budgeting app replays earlier turns, thinking blocks included, its cleanup routine has to skip this field entirely.